The retrieve call for Claude API user profiles takes one profile ID and returns that profile along with its zero data retention (ZDR) approval status. Platforms use it when their customers, called end customers, apply directly to Anthropic for ZDR on Covered Models. The list call is no substitute, since it omits the status. With the Anthropic Python SDK, the status is read from `programs`:

```python
client = anthropic.Anthropic()

profile = client.user_profiles.retrieve(profile_id)

print(profile.programs)
```